The mcp-integration skill in Anthropic's plugin-dev toolkit for Claude Code plugins covers four types of Model Context Protocol (MCP) server: stdio (local), SSE (hosted/OAuth), HTTP (REST) and WebSocket (real-time). It includes three example configurations, for stdio, SSE and HTTP, and three reference docs named server-types, authentication and tool-usage. Trigger phrases for the skill include "add MCP server", "integrate MCP" and "configure .mcp.json".